During an event-planning discussion in Slack, Nadia asked Claude one question about catering numbers. Now it follows every reply in the thread, and she has been starting new threads just to get away from it.

Claude Tag, the Claude app in Slack, follows replies once a thread is active, and a plain sentence stops that. Nadia posts in the thread:

```
stay quiet in this thread unless tagged
```

Claude then stops following that active thread.

If her team decides Claude doesn't belong in the channel at all, the next step up is a Slack command run in the channel:

```
/remove @Claude
```

After that, Claude can no longer read or post there. Neither action deletes data: the channel's memory and routines stay on record, and adding Claude back restores them.